**I set our connector's write tools to "Always allow" for the whole org, but some members still get asked for approval every time. It works fine on my account. What's going on?**

On a Claude Enterprise plan, a member's custom role can also limit connector permissions. Claude compares the role's permission with the organization-wide setting you chose for the connector's tools and applies whichever is stricter. If a role is set to "Always ask," your "Always allow" doesn't raise its members above that level, so they keep being asked.

Your own account behaves differently because role limits apply only to members whose role is set to "Custom." An Owner or Admin who tests with their own account may not see what those members see. Check the connector permissions in the affected members' custom role.